# Comparison: `POST` and `DELETE` under a restricted compliance configuration

The Claude Tag API, a beta limited to Claude Enterprise organizations, treats an organization differently when it has a restricted compliance configuration, such as zero data retention. The difference follows the HTTP method.

| Action | Restricted compliance configuration | Other organizations |
| --- | --- | --- |
| Any `POST`, including one that only clears a value | Refused: `403`, `compliance_configuration_restricted` | Not refused for this cause |
| `DELETE` | Still accepted | Accepted |
| Removing a Slack channel while Claude is on in it | Allowed | Refused: `400`, `slack_channel_enabled` |

**Removing channels.** For most organizations, removal takes two steps when a channel's own or inherited setting turns Claude on: set `enabled` to false on the channel, then remove it. Skipping the first step returns `slack_channel_enabled`. An organization under a restricted compliance configuration can remove the channel with Claude still on.

**The code has a second cause.** Seeing `compliance_configuration_restricted` doesn't prove that every `POST` is blocked. An organization with a customer-managed encryption key can receive the same code, and in that case the API can refuse some requests. The message is the same:

```text
this organization's compliance configuration does not let Claude Tag store anything new
```

Whichever cause applies, the Anthropic account team can say what the organization is able to change.

**A deletion can fail for an unrelated reason.** Deleting a credential from a Claude Tag Bundle returns `403` with `claude_tag_credentials_not_enabled` when the organization can't use the credential endpoints. An organization owner has to delete that credential in claude.ai.